**Questions and answers on access to Code with Claude: Extended San Francisco**

*What was the event, and why did it exist?*
Code with Claude: Extended San Francisco, dated May 7, 2026, was a second day that Anthropic added to its Code with Claude event. The company said that demand for in-person attendance at Code with Claude had far exceeded its expectations, and that the extra day was meant to open the event experience to more people.

*Did it cost anything to attend?*
No. Attending in person was free.

*Who received invitations?*
Space was limited. Given the demand for in-person places at Code with Claude, Anthropic extended invitations for the May 7 event to people who had already applied for Code with Claude.

*Could people watch it live from elsewhere?*
Anthropic said that Code with Claude: Extended would not be livestreamed. It also said that the sessions would be recorded and made publicly available after the event, which was the route it offered to anyone not in the room.

*What required planning ahead for those on site?*
Office hours did. They were scheduled to run all day, but attendees had to sign up for them in advance. Demos also ran all day and worked differently: attendees could simply drop by between sessions.